Devon listed a single tool in his agent's configuration and assumed everything else was off limits. Then he watched Claude call a tool that wasn't on his list.

In the TypeScript Agent SDK, the `allowedTools` option of `query()` (`string[]`, default `[]`) is a list of tools to auto-approve, apart from the calls that still need approval. It doesn't restrict the session: Claude can still call the session's other tools. To block a tool, Devon needs `disallowedTools`.

```typescript
import { query } from "@anthropic-ai/claude-agent-sdk";

for await (const message of query({
  prompt: "Summarize this repository",
  options: { disallowedTools: ["Bash"] },
})) {
  console.log(message);
}
```

Here the bare name `"Bash"` removes that tool from Claude's context. `allowedTools` has one side effect to remember: if Devon names one of the task-tracking tools there, Claude Code also opts the session in to them.